`schema_enforcement_failed` is a way that a Claude API response can stop on Claude Opus 5.6 and Claude Sonnet 5.6. It can occur on requests that use structured outputs or strict tools, so code that relies on either feature should be ready for it. A second change on these two models concerns `display: "summarized"`, the thinking setting that returns a summary of the model's thinking: the summary text is delivered only once the thinking block ends.